**Q: My log shows `REVIEW-RUN-INCOMPLETE`, and once it said `cost_usd=0.0000`. How do I read these lines?**

The Claude Cookbook's `scheduled_review.py`, a Python Claude Agent SDK reviewer, prints that marker and exits 1 when a run ends on a terminal error result, most often an exceeded bound. `subtype` names what ended the run, and bounds and schema failures add `reason`. A run capped at `max_turns=1` prints a line beginning:

```
REVIEW-RUN-INCOMPLETE stage=cold subtype=error_max_turns reason=max_turns
```

A bounds failure keeps the session file, and the fix is a config change. If you see `stage=usage` with exit code 2, the invocation itself is wrong, such as a missing repository argument, so fix the crontab entry.

The zero doesn't mean the run was free. After a session crash the line can print `cost_usd=0.0000`, meaning the cost is unknown.